Building a non-beta Messages API request to Claude in C#, and reading the response, draws on one group of types in Anthropic's official C# SDK. The group includes `MessageCreateParams`, `Model`, `Speed`, the message types `UserMessageParam` and `AssistantMessageParam`, and the `Tool*` classes that define tools. It also includes `ContentBlock`, `TextBlock`, `ToolUseBlock` and `ToolResultBlockParam`. One import supplies all of them, and that namespace is `Anthropic.Models.Messages`:

```csharp
using Anthropic.Models.Messages;
```